Reviewing old bug reports, a maintainer of a Model Context Protocol (MCP) client notices a pattern: a tool's input rules passed on the server and then failed validation in the client, although neither side seemed broken. SEP-1613, an MCP proposal created on 2025-10-06, was written to address this kind of problem.

At that time the MCP specification did not state which JSON Schema version applied to schemas embedded in messages. Community discussion showed implementations split between draft-07 and 2020-12. SEP-1613 named three consequences: clients and servers that assumed different versions hit validation failures, SDK ecosystems diverged, and uncertain developers had to pick a version arbitrarily. It resolved the ambiguity by making 2020-12 the default. The maintainer can cite SEP-1613 to explain those reports, while relying on the current MCP specification for today's requirements.